**There's a `CLAUDE_CODE_MESSAGING_TOKEN` in my Bash environment, and I pasted it into a chat by mistake. What is it, and what now?**

That token belongs to your session's inbox socket, the path where other sessions on the machine deliver messages. Claude Code v2.1.228 or later exports `CLAUDE_CODE_MESSAGING_TOKEN` to hooks and Bash commands in sessions that bind such a socket. Its purpose is scripting: a script can send the token when it posts to the socket.

Since you shared it by accident, revoke it, which Claude Code allows. Don't try to fix things by writing a replacement value into the `env` block of a settings file, because settings `env` blocks can't set this variable.